Devon began configuring his agency's new Claude for Government deployment on Friday and stopped halfway. On Monday he signed in, landed on a screen that didn't look like the tenant admin pages, and couldn't find his way back to the guided setup.

Two things get him there. First, the links in the page footer lead to the tenant view when an administrator arrives in a different view. Second, Claude for Government shows a **Resume setup** banner across the top of the tenant admin pages for as long as required setup steps remain unfinished. The button on that banner opens the tenant setup wizard, the guided sequence that prepares a new tenant for the agency's staff.

Devon uses the footer link to switch to the tenant view, finds the banner at the top, and clicks its button to reopen the wizard.